`journaled` wraps each subagent run in the Claude API's Python orchestration mode example, a script that fans tasks out to parallel subagents:

```python
return journaled(prompt, lambda: run_subagent(model, prompt))
```

Behind the example's journaling is a local JSON file. A harness for real workloads typically keeps the journaling pattern and replaces that file with a durable store. The store should meet two requirements: it survives process restarts, and it remains safe when writers on several machines write at the same time.